`vaultID`, `displayName` and `auth` are the three named arguments used with `$client->beta->vaults->credentials->create` to save a Slack MCP (Model Context Protocol) OAuth token in a Claude Managed Agents (beta) vault. In the PHP SDK, `auth` is an array whose `type` is `mcp_oauth`. It also holds Slack's server URL, the access token, the expiry timestamp and a `refresh` array.

```php
$credential = $client->beta->vaults->credentials->create(
    vaultID: $vault->id,
    displayName: "Alice's Slack",
    auth: [
        'type' => 'mcp_oauth',
        'mcp_server_url' => 'https://mcp.slack.com/mcp',
        'access_token' => 'xoxp-...',
        'expires_at' => '2026-04-15T00:00:00Z',
        'refresh' => [
            'token_endpoint' => 'https://slack.com/api/oauth.v2.access',
            'client_id' => '1234567890.0987654321',
            'scope' => 'channels:read chat:write',
            'refresh_token' => 'xoxe-1-...',
            'token_endpoint_auth' => [
                'type' => 'client_secret_post',
                'client_secret' => 'abc123...',
            ],
        ],
    ],
);
```